**Per-role tool scoping and what it achieves**

Per-role tool scoping means giving each subagent in a Claude Managed Agents (beta) multiagent team only the tools its job calls for. The Claude Cookbook's sales-proposal example names two benefits. First, the pricing specialist is kept from pulling a competitor's number off the web, since its job rests on the internal rules file and the seat count. Second, the full case-study library stays out of the coordinator agent's context, because a separate specialist reads the library and reports back the two best matches.